**Q: The MCP Inspector shows `docs://documents` under Resources, but my `docs://documents/{doc_id}` resource isn't in that list. Did it fail to register?**

Check the other list first. The MCP Inspector, the web tool for testing a Model Context Protocol (MCP) server, separates the two resource types. Direct resources, which have static URIs like `docs://documents`, appear in the main "Resources" section. Templated resources, whose URIs include parameters like `docs://documents/{doc_id}`, show up under "Resource Templates".

Your parameterized resource belongs under "Resource Templates", so its absence from the main section is expected. You can click any resource in either place to test it and see the exact response structure your server returns.